**Choosing the tool name for a path rule**

A path-based permission rule in Claude Code only takes effect when it uses a tool name that can match. A rule you would be tempted to put on Write belongs on Edit, as `Edit(<path>)`. One you would put on Glob belongs on Read, as `Read(<path>)`. The forms `Write(<path>)` and `Glob(<path>)` match nothing, and a configuration warning containing `never matches` appears for both.